**Console-bought credit and invoices for app-billed Claude usage**

Credit purchased in the Claude Console can cover Claude API requests that an app charges to an organization, provided the credit was bought for that organization. An organization on invoiced billing is invoiced for such requests. The direction of billing identifies whose account counts: your customer's if your app does the charging, or yours if you are the customer of another company's app. These payment rules apply to Linked billing, which is in beta and works through a Claude Platform OAuth app.